Clinic profile, Jurisdiction and Supervision style are three of the configuration sections that the customize skill shows in Anthropic's legal-clinic plugin for law school clinics. Clinic profile holds the clinic name, host school, faculty lead, active practice areas and case type limits. Jurisdiction holds the primary state, courts, agencies and the local rules path. Supervision style is either informal or a formal review queue; in the formal case it also specifies who reviews what before it goes out.